Picture a script that tracks dynamic workflow runs in Claude Managed Agents (beta) and sits silent after the session paused at its budget or the agent gave up on an error. The script is behaving as written, because the basic loop leaves an idle only for `end_turn` with no run open. To react to these two situations, extend the `session.status_idle` branch with cases for `budget_reached` and `retries_exhausted`. A run that ends during a budget pause gets the agent's follow-up turn only after the budget is raised or removed.